Marcus manages the orchestrator for his company's Claude Code self-hosted runners. He wants his script that starts runners to know which team a session belongs to, and he wants every hook to see a session ID.

Claude Code 2.1.328 supplies both pieces. A user labels a session for the `spawn-runner` hook by passing `--metadata key=value` to `claude --environment`. On the orchestrator side, `--hook-label` on `claude self-hosted-runner orchestrator` chooses which session labels get handed to that `spawn-runner` hook.

For identification, the release sets both `CLAUDE_RUNNER_SESSION_UUID` and `CLAUDE_CODE_REMOTE_SESSION_UUID`. They are present for the session itself and for its `checkout`, `post-session` and `spawn-runner` hooks, so Marcus can read either variable in any of those scripts.